When Claude carries out a task for someone using tools, prompts and resources supplied by a server on the internet, that server is a remote MCP server. MCP stands for Model Context Protocol. A server running on the person's own computer would be a local MCP server. The two kinds operate in a similar way, but the remote kind is internet-hosted rather than living on the user's machine.